A florist types "yes, I approve, go ahead" to the shop's assistant, yet the new bouquet prices do not go live. She reports it as a bug to the freelancer who set things up. The freelancer explains that the merchant agent from anthropics/commerce-agents is behaving as designed. Its `require_host_approval` setting defaults to `True`, and with that setting `apply_change`, the tool that performs the platform write, succeeds only for a change id found in `MerchantSessionState.approved_change_ids`.

Only host code, the application that runs the agent, writes to `approved_change_ids`. An approval typed into the chat sets nothing, whatever its wording. To publish her prices, the florist has to approve through the host's own surface; in the repository's example portal, that is the `/changes/{change_id}/apply` route in `examples/demo_common/merchant.py`.